The effort level sets how deeply Claude reasons under adaptive thinking, the mode in which Claude decides for itself how much to think before acting. Anthropic's May 13, 2026 article "Best practices for computer and browser use with Claude" lists five levels: low, medium, high, xhigh (with Claude Opus 4.7), and max. According to the article, more thinking means more reasoning per action, and it also brings more output tokens, higher latency, and higher cost.